`npm:@anthropic-ai/sdk` is the specifier that imports the Anthropic TypeScript SDK on Deno (v1.28.0 or higher is supported). To add a proxy, give the proxy URL to `Deno.createHttpClient`, then pass the resulting HTTP client to the SDK as `client` inside `fetchOptions`, the object of custom options for `fetch`.

```typescript
import Anthropic from "npm:@anthropic-ai/sdk";

const httpClient = Deno.createHttpClient({ proxy: { url: "http://localhost:8888" } });
const client = new Anthropic({
  fetchOptions: {
    client: httpClient
  }
});
```